**Q: Here's an odd one. Users who upgrade from the previous version of our Zoom Windows Meeting SDK app tell us sharing has stopped working. What's going on, and how do I stop it happening?**

Old CPT components from the earlier package are still registered on those machines. CPT components are SDK files with names such as `CptShare.dll` and `CptInstall.exe`. This is the cause given by the Zoom plugin's deployment guide in Anthropic's knowledge-work-plugins repository, based on Zoom Windows Meeting SDK v6.7.2.26830. Run this command with administrator privileges before installing the new version:

```cmd
cptinstall.exe -uninstall
```

Making it part of your upgrade process lets users who had an older package use the share function normally.